A real-estate startup writes listing descriptions with an older Claude model and is migrating to a current one, mainly to pay less. It has an eval but cannot afford to run every model at every effort setting.

An eval-driven cost search walks the grid of model tiers and effort levels like a staircase. Enter at low effort on the highest new-generation tier that is cost-plausible, meaning its low cell could reasonably compete on price. Step down a tier on a pass and right to higher effort on a fail. Prune by the cost of the incumbent, the passing cell currently held.

Two cells sit outside the grid. Above it is the frontier tier's low-effort cell, the extension considered on a fail. Below it is the old model at low effort, the round-0 diagnostic, which is run before the grid spends anything.